# Design note for network teams: Claude Code and the Claude for Government gateway

Claude Code, in early access in Claude for Government, reaches the service through a gateway whose address is set by the `forceLoginGatewayUrl` key in each device's managed settings. Three network decisions affect whether it works.

## Reachability

Devices need a route to the gateway over HTTPS on port 443, and two messages can signal a broken one. `Could not resolve gateway host`, or a similar connection error for the address on screen, means the device cannot get there or the configured address is not the gateway address. Restore the route or correct the key, then restart Claude Code.

`Couldn't load settings from Cloud gateway <address>`, shown as Claude Code exits at start or right after sign-in, has two possible causes: the gateway was unreachable, or the settings it sent could not be applied. The remainder of the message says which. It is a network task when the text says to check the network connection. In that case confirm port 443 access and have the user start again. In the other case, or if the error persists, contact your Anthropic representative.

## Proxy address scheme

A proxy address starting with `https://`, combined with a Claude Code version before 2.1.307, is the likely cause of `Login Error: Hostname/IP does not match certificate's altnames` at sign-in. Update Claude Code and have the user try again. The setup as a whole requires 2.1.336 or later.

## TLS inspection

All inspecting appliances should present an identical certificate for the gateway's host on each connection. When a different one turns up partway through, sign-in ends with `The gateway's TLS certificate changed during sign-in`. Align the appliances first, and then ask the user to sign in again.